The monthly spend cap in Linked billing (beta, Claude API) is an optional limit that a customer can set for a developer's app when approving it. It applies to that app. When the customer reaches the cap, the Claude API refuses requests billed to that customer. A separate limit has the same effect: if the customer's Claude organization hits its own monthly spend limit, requests that the app bills to the customer are refused as well.